**Fallback model won't accept my `task_budget`. Swap in another value?**

*Claude refused a request that set `output_config.task_budget`. I hold a fallback credit token, but the retry model rejects that setting.*

Don't substitute a value. What you can do depends on the beta that the refused request sent.

If it sent `server-side-fallback-2026-07-01`, the token lets the retry omit `thinking`, `output_config.effort` or `output_config.task_budget` when the fallback model rejects that value. Delete the field entirely.

With a token from any other beta, a rejected setting leaves no valid retry, except for effort and speed. A rejected `task_budget` then means retrying without the token.

Fallback credit is in beta, and Amazon Bedrock and Claude Models on Google Cloud (Google managed) return a 400 error for `server-side-fallback-2026-07-01`.